**Values of `managed_settings.sources`**

The `managed_settings.sources` array on Claude Code's `claude_code.managed_settings_resolved` OpenTelemetry event (v2.1.274 or later) names each managed source that delivers a policy key with one of these strings:

- `"remote"`: server-managed or gateway-delivered settings.
- `"plist"` or `"hklm"`: the MDM or OS-level policy.
- `"file"`: managed settings files and drop-ins.
- `"parent"`: settings that an embedding host supplies.
- `"hkcu"`: the Windows HKCU registry value, when Claude Code selects it.